**`items.capabilities.structured_outputs`**

`items.capabilities.structured_outputs` is one of the capability blocks returned for each model by the `anthropic_models` data source of the Anthropic Terraform provider, which manages an Anthropic organization and Claude Managed Agents resources as code. The block has a single attribute, `supported`, a read-only Boolean that indicates whether the model supports structured outputs.

```text
items.capabilities.structured_outputs.supported   (Boolean)
```